**How far behind Analytics API figures run**

Usage and cost data from the beta Claude for Government Analytics API lags by one to two hours. At 15:30 UTC, for instance, a response stops at usage up to 14:00. Because of the lag, a recent row can be incomplete: when the end of its period (`ending_at`) falls after the cutoff, fetch that row again later. A range may also have no usage available yet, in which case the cutoff comes back as `null`. Each response reports the cutoff in `data_refreshed_at`.